**Design note: where Claude Managed Agents code runs**

Claude Managed Agents (beta) lets you decide where an agent's work executes. The setting lives in the environment, which is the configuration that determines where sessions run. A session is a running agent instance working on one task. An environment points either to an Anthropic-managed cloud sandbox or to a self-hosted sandbox on your own infrastructure.

**Cloud sandboxes.** These are secure sandboxes that come with packages already installed and with network access. They suit teams that want as little infrastructure as possible.

**Self-hosted sandboxes.** With self-hosted execution, the sandboxes sit on infrastructure under your control. The option exists for organizations that have compliance or data-residency requirements to meet.

**Self-hosted Claude Managed Agents.** The name is similar, but the scope is larger. Here the entire Managed Agents service runs on your infrastructure. Self-hosted execution is about the sandboxes, whereas the self-hosted service covers the whole product.

| Option | What is on your infrastructure |
| --- | --- |
| Cloud sandbox | The sandbox is not, because Anthropic manages it |
| Self-hosted sandbox | The sandboxes |
| Self-hosted Claude Managed Agents | The whole service |

The distinction matters for data retention. Claude Managed Agents is not eligible for Zero Data Retention (ZDR). The one exception is self-hosted Managed Agents under Legacy ZDR, and that exception names the self-hosted service. Sessions are stateful resources, so their transcripts remain stored until you delete them. A design document should therefore say precisely which of the two self-hosted options it means.